Anyone looking for a permission to archive a webhook on Claude Platform on AWS will find none among the six webhook actions in the `aws-external-anthropic` AWS IAM namespace. Removal is `DELETE /v1/webhooks/{id}`, authorized by `DeleteWebhook`. On the collection route `/v1/webhooks`, `POST` needs `CreateWebhook` and `GET` needs `ListWebhooks`. On `/v1/webhooks/{id}`, `GET` needs `GetWebhook` and `POST` needs `UpdateWebhook`. Regenerating the signing secret through `POST /v1/webhooks/{id}/regenerate_signing_secret` needs the sixth action, `RotateWebhookSecret`.